For a tutoring app, Samuel wants students to chat back and forth with an agent, with messages flowing in both directions. He plans to create one client object at startup and share it among separate asynchronous parts of his Python program.

`ClaudeSDKClient` is the right class, but the sharing plan needs to change. Version 0.0.16 of the Python Claude Code SDK, renamed the Claude Agent SDK in 0.1.0, introduced `ClaudeSDKClient` for bidirectional streaming conversation. Version 0.0.22 then added a restriction: `ClaudeSDKClient` could no longer be run in different async contexts. Samuel restructures the app so that each client is run within a single async context. Code that moved a client between contexts on a release before 0.0.22 needs the same rework when it is upgraded.